Writing a cleanup step that deletes thinking blocks before a different Claude model takes over is a mistake, and so is storing one transcript for each model. When Claude Opus 5.5 receives reasoning from Claude Fable 5.1 that it can't read, the Claude API sets those blocks aside for that request alone, raises no error over them, and the reply is produced without them. Swap the model ID and resend everything; preserved thinking sorts out which blocks are usable.